Two services that Daniel maintains call the Claude API from different workspaces of the same organization. One of them benefits from the access his company was approved for, and the other seems not to. He has been comparing the code line by line.

The workspace is worth checking first. In the Claude Console, a program, meaning the access that Anthropic issues to an approved organization, applies only to API traffic from workspaces that meet the program's requirements. Belonging to the approved organization is not enough. If the second service's workspace misses a requirement, its traffic is not covered. An organization Admin can confirm this by going to Organization settings > Programs, selecting the program and reading the Workspaces table, where a workspace marked with an issue does not meet a requirement yet.